The kind of artifact under edit determines which review mode to recommend for hill-climbing a Claude-powered app on an eval. Is it copy that customers will read? Is it legal, medical or regulated content? Has the owner said a human must be responsible for it? A yes to any of these favors gating every round, so a person accepts or rejects the diff before the eval runs. This per-round diff approval is recorded in `_state.json` under `approve_each_round`.